**`limit`, `page` and `next_page` in List Deployment Runs**

`limit` and `page` control pagination on `GET /v1/deployment_runs`, the beta Managed Agents endpoint of the Claude API. `limit` sets the maximum results per page, with a default of 20 and a ceiling of 1000. `page` takes the opaque cursor that the previous response returned in `next_page`. An invalid or expired cursor returns 400. Once no more results remain, `next_page` is null.

```
GET /v1/deployment_runs?limit=1000
```